**An engineer only needs to check how our Claude OpenTelemetry destinations are configured, never edit them. Must we make her an admin for that?**

No, viewing and managing are separate permissions. A destination is the saved configuration of an observability platform's OTLP endpoint and its authentication. In a Claude Console organization, the developer role can view destinations, and the admin role is the one that adds and changes them.

On Claude Models on Google Cloud (Anthropic managed), the IAM role decides instead. Grant her `roles/claude.user`, which lets her view destinations with the API. Reserve `roles/claude.admin` for people who need to open the Console and add and change destinations.